The **Status** tab of Claude Code's `/status` command labels its gateway rows with the name of whichever cloud provider sits behind the LLM gateway, an organization's proxy to the model provider. Google Cloud's Agent Platform, for example, produces `Vertex base URL` and `GCP auth skipped`. Microsoft Foundry is an exception: its auth skipped row appears only when `CLAUDE_CODE_SKIP_FOUNDRY_AUTH` is set. Sessions that also route through a corporate proxy get a `Proxy` row containing the proxy URL.